Dashboards, alarms, SQL, appliance health and project costs each have named tools in one industrial connector for Claude. Dashboard and chart tools include `get_dashboard_details`, `get_dashboard_image` and `describe_chart_types`, and alarms have `create_alarm` and `delete_alarm`. Other entries are `get_appliance_health`, `get_appliance_logs`, `execute_sql`, `estimate_project_cost`, `delete_transform`, `docs_search` and `ask_board_builder`. These tools are part of IronFlock, a connector in the Claude marketplace.